Tomás walked away while Claude Code was asking permission to run a command. When he replied later, his session resumed on a different machine while the first machine was still pushing its snapshot. His administrator suspects a bug, but the ordering is expected.

In a Claude Code self-hosted environment (public beta on Team and Enterprise plans), the snapshot comes from the runner's `post-session` hook. On a runner on v2.1.236 or later, when the session being released is waiting for the user to answer a prompt, such as a permission prompt, the runner releases it first and then runs the hook. A user message sent during the hook can resume the session on another runner before the hook finishes. Sessions that are idle after a turn or that timed out at startup get the opposite order.

Before v2.1.236, the runner released first and ran the hook afterward in both cases.